**Q: Which OneLogin field should feed the email to Claude? We built a custom field for it, but it's empty for some staff.**

Use the standard Email field. It is designed to hold a valid email address, which makes it the most reliable source, and it is the recommended choice for both SCIM provisioning and SAML single sign-on. Custom user fields that are mapped but blank for some people are a known reason to switch to it. So is a Username field containing a short name or employee ID in place of an email. This guidance covers Claude Enterprise plans and Console organizations using SCIM, and a full provisioning re-sync is needed after changing the mapping.